On Monday morning, a help desk technician at a university hears from several researchers that the mode with automatic safety review is off in Claude Desktop on 3P. On Friday, a colleague had pushed a long edit to the classifier's rules.

The edit is the first thing to inspect. The mode is Auto mode, in which a safety classifier reviews Claude's actions and blocks those it judges risky, and the `autoModeRules` key holds the organization's rules for it. A value that Claude Desktop can't read turns Auto mode off until it is corrected. Two examples are a value with a misspelled member and one with more than 16,384 characters of JSON.

The technician should compare the member names with the real ones (`environment`, `allow`, `soft_deny`, `hard_deny`), check the length of the JSON, and deploy a corrected value.